**Frames in the srt-proxy decider protocol, version 1**

A frame is the unit of messaging between `srt-proxy`, Anthropic Sandbox Runtime's standalone HTTP proxy, and its decider, the separate process that approves requests. In protocol version 1 it consists of a 4-byte big-endian length and then exactly that many bytes of one UTF-8 JSON object. The object's `t` field names the message. Frames are capped at 1 MiB, with one exception: `body` carries up to 32 MiB of request body as base64 in a single frame, so it can reach 44,739,302 bytes (about 42.7 MiB).